**Timeline: the rhythms of the Nakama fleet**

Shahboz Ibragimov's Nakama is a crew of sales agents on Claude Managed Agents, supported by Claude Tag, which is Claude working as a member of a Slack workspace. The Anthropic Japan business development representative described these cycles in a post dated October 16, 2026.

**Morning.** Claude posts a brief of product and pricing updates. The coordinator, the agent that acts as the fleet's operations manager, picks up the brief and writes whatever changes are necessary into the shared knowledge base.

**At each scheduled run.** A working agent wakes up, does its pass and stops. Ibragimov credited most of the fleet's efficiency to design choices of this kind. Alongside the schedules, he pointed to giving each agent a single job, which keeps its instructions focused, and to shared memory, through which a correction made once is reused everywhere.

**While a reply is pending.** When a customer or another team must answer first, Claude Tag sets a reminder for itself to check back on a set day. In the thread he showed, the reminder was for Tuesday, to see whether the customer had replied and whether the deal desk had answered the ticket.

**When the reminder comes due.** Claude checks and reports the status in the same Slack thread. If someone needs a nudge, Claude writes the message and tags Ibragimov, who sends it.

**Over the week.** A weekly log records what the agents get through. Valuing each task at the time it would have taken him by hand, Ibragimov put the saving at around 60 hours of work. He said he used that time for customer conversations, outbound strategy, cross-functional projects and helping teammates build fleets of their own, work that agents could not yet do effectively.